**Feature requests, answered: equipping a release-notes agent**

A product manager sent four requests for an agent that drafts release notes with Claude Managed Agents. Each reply names the part of the platform that meets the request.

*"It should read our changelog files and look things up online."*
The pre-built agent toolset covers both. One entry in the agent's `tools` field is enough:

```json
{"type": "agent_toolset_20260401"}
```

With it, the agent can read files, search the web, write code and more. Its permission policy is `always_allow` unless one is configured. MCP tools and custom tools can be listed in the same `tools` field.

*"It should reach a third-party service."*
Standardized third-party capabilities come from MCP (Model Context Protocol) servers. They are listed in the agent's `mcp_servers` field.

*"It should know our product terminology and release conventions."*
That is domain-specific context, the job of Skills. Skills go in the `skills` field and provide their context with progressive disclosure.

*"It should run on the cloud we already use."*
Claude Managed Agents is a beta on four platforms, and its beta header is `managed-agents-2026-04-01`:

- Claude API
- Amazon Bedrock
- Claude Platform on AWS
- Claude Models on Google Cloud (Anthropic managed)

The two AWS-related entries are separate platforms. On Amazon Bedrock, parts of defining an agent work differently, so a team choosing it should check the Bedrock-specific behavior before reusing a definition written for the Claude API.